A 403 response on Claude Models on Google Cloud (Anthropic managed) can come from Google. Two checks come first. Confirm that `claude.googleapis.com` is enabled on the Google Cloud project. Then confirm that the caller has `roles/claude.user` or `roles/claude.admin`. Organization-level routes, whose paths start with `/v1/organizations/`, need `roles/claude.admin`. If both checks pass, continue with the Claude API's general causes of 403 Forbidden.